**Q: Getting a 400 from claude-sonnet-5-6 with `thinking.type` set to `between_tools`. Why?**

Claude Sonnet 5.6 doesn't accept that value. `between_tools` is a setting that skips up-front thinking, and thinking can't be turned off on Sonnet 5.6, so any Messages API request to `claude-sonnet-5-6` that sets `thinking.type` to `between_tools` returns a 400 error. Anthropic's changelog entry of December 21, 2026 describes always-on thinking as a breaking change from Claude Sonnet 5.5. To fix the request, set `thinking.type` to `adaptive`, which lets Claude Sonnet 5.6 decide how much to reason before answering.